A screenwriting tool draws a divider in the draft reading "model A passed to model B". Its developer inserted the two handover values straight into the label and got braces on screen where names should be.

Those values are objects. With server-side fallback, a beta feature that retries a refused request on another model (header `server-side-fallback-2026-07-01`, on the Claude API and Claude Models on Google Cloud (Anthropic managed)), the `fallback` block has `from` and `to` fields that each hold a `model` ID:

```json
"from":{"model":"claude-opus-5-5"},"to":{"model":"FALLBACK_MODEL_ID"}
```

`from.model` is the model handing off, here `claude-opus-5-5`. `to.model` is the model that takes over, shown with the placeholder `FALLBACK_MODEL_ID`. The divider should use those two nested strings.